# Profiles: Four Organizations Describe Their Work with Claude and Anthropic

Several organizations quoted on Anthropic's Claude for legal teams page explain what they build with Claude or alongside Anthropic. Their statements differ in emphasis.

Legora drew the clearest line between its role and Anthropic's: "Anthropic builds the underlying intelligence; Legora turns it into production-ready systems." It embeds Claude into workflows, safeguards and interfaces for lawyers. On the model itself, Legora said Claude Opus 4.7 was a step forward in reasoning for complex legal work, being more consistent across long documents, better at handling nuanced instructions and more reliable in high-stakes workflows.

Freshfields described a relationship that is deepening. The approach in the Freshfields Lab, it said, has always been to build on the best available technology, and Claude's capabilities have become an essential part of the firm's proprietary AI-powered solutions. The further step is co-development with Anthropic of agentic workflows able to handle multi-step legal tasks end-to-end.

Solve Intelligence focused on patent work. It benchmarks every frontier model on multi-step reasoning over long technical documents, on chemical structure recognition and on complex diagram interpretation. Claude Opus 4.7 was a clear step up in its assessment, and the company tied that model to raising the bar in four areas: drafting, prosecution, search and litigation-grade claim charting.

Thomson Reuters spoke about trust. It argued that the future of AI will be defined by whether results can be trusted. For professionals, it said, that requires AI that is grounded in authoritative content, validated for accuracy and built with security at its core. Thomson Reuters said it is leading in this area through its work with Anthropic.